A comic-book marketplace reuses an AWS account from a prototype whose Anthropic organization was deleted. Its new bucket fails exactly one check, and the developer wonders whether he needs a fresh AWS account.

He is connecting Amazon S3 as customer-owned storage for Enterprise Frontier Safeguards (EFS, beta). The failed **Test setup** check begins "Another organization's External Storage", where an External Storage is Anthropic's record of a bucket. It fails when another Anthropic organization has used part of this setup, or when the bucket name is in use in a different AWS account. Storage destinations of a deleted organization can count too.

Since another organization has used this AWS account, he can keep the account. He confirms that he deployed the file the **Connect storage** dialog in the Claude Console gives for this bucket, then tests again. A repeat failure calls for a new bucket name.